The `concepts/` folder of the zoom-meeting-sdk-windows skill (partner-built Zoom plugin, anthropics/knowledge-work-plugins) holds three documents besides the architecture pattern. `singleton-hierarchy.md` is a navigation guide for Zoom Windows Meeting SDK services, which form a service tree 4 levels deep. `custom-ui-architecture.md` explains how Custom UI rendering works, including child HWNDs, D3D, layout and events. `custom-ui-vs-raw-data.md` is a decision guide for choosing between SDK-rendered and self-rendered Custom UI.